**Should `additionalProperties` be `additional_properties` in Ruby?**

*Reviewing a call to Claude's Ruby SDK, I noticed one camelCase key among all the snake_case ones. It looks like a typo, and I'd like to tidy it up.*

Leave it as it is. Two vocabularies meet in a raw-schema request for structured outputs. The request parameters belong to the SDK call and are snake_case: `max_tokens` and `output_config`. The contents of the `schema` hash are JSON Schema, and the keyword there keeps its own spelling, `additionalProperties: false`.

```ruby
max_tokens: 1024,
output_config: {
  format: {
    type: "json_schema",
    schema: {
      type: "object",
      properties: { email: { type: "string" } },
      required: ["email"],
      additionalProperties: false
    }
  }
}
```

The key also has to be there: Claude's structured outputs call for `additionalProperties` set to `false` on every object in the schema.